**Briefing: Claude for Nonprofits, the October 2026 plugin and two related webinars**

On Oct 26, 2026, Anthropic published an article titled "Expanding Claude for Nonprofits." It introduced a new Claude for Nonprofits plugin, which brings new skills to every verified nonprofit organization. According to Anthropic, the plugin takes on the operational work that stretches small teams, and the company named three areas where that work falls: fundraising, marketing and hiring. The word "verified" is the condition to note, since the article describes the plugin's reach in terms of verified nonprofit organizations.

Two of Anthropic's on-demand webinars for nonprofits cover neighboring ground, one on delegating work and one on administration.

"Cowork for Nonprofits" is about Claude Cowork, which Anthropic describes as "Claude you can hand off work to, not just chat with." The user explains what is needed and points Cowork at the source material. On claude.com, this webinar carries the tags Claude for Nonprofits and Claude Cowork.

"Claude for Nonprofits: An Admin's Guide to Data Handling and AI Policy" has a narrower audience: the admin in charge of a nonprofit's Claude settings. Anthropic says it supplies two things, namely the answers to data questions in writing and a one-page AI use policy. Its tags are Claude for Nonprofits and Claude Enterprise.

The article and both webinars are among eight resources listed on the Nonprofit resources page of claude.com, under the heading "How nonprofits work with Claude."